Growing AI adoption in Korea by pairing Claude with its own industry expertise was the goal stated by Samsung SDS on becoming a reseller. Agentic AI and agentic coding were the focus named by LG CNS for bringing Claude to customers across industries. Both companies made these statements as launch partners of the reseller program that Anthropic announced for the Claude Partner Network.